During code review of a music mastering bot, a teammate objects to the recovery logic. If the server just rejected a finished track's result, why would resending it with the whole conversation work any better?

The answer lies in the two request types of a Messages API message thread (beta, header `message-threads-2026-08-12`). A continue request, `"thread": {"type": "continue", ...}`, adds to a stored conversation and can refuse an async tool result with a 404 `thread_not_found`. A create request, `"thread": {"type": "create"}`, carries the full `messages`, `system` and `tools`, and it accepts every result that a request without `thread` accepts.

The replay is therefore sound: a result that is valid without a thread is valid on create. That holds for the create request only, since later continue requests on the new thread can return the 404 again.